Typing "AI" into Syracuse University's former class search brought up painting courses. The system was keyword-based, and the letters "ai" sit within the word "painting," so it counted them as a match. According to Anthropic's case study, Syracuse moved class selection from keyword search to natural language queries with a new tool running on Claude Opus 4.6, named Clementine.